`supportsFastMode` is a boolean attribute of an `inferenceModels` entry in Claude Desktop on 3P. It offers significantly faster output at the same model quality in Code, at a higher rate. Set it only if the provider offers it for that model. It works only with the Claude API, Vertex AI or a gateway; on Vertex AI, for Claude Fable 5.2 with `inferenceVertexRegion` set to `global`, `us` or `eu`. An ID that ends in a date, or cannot be matched to a Claude model with fast mode, does not get it. Several entries naming the same Claude model must all set it, or none gets fast mode.